**Briefing: the earnings update template in Anthropic's financial-services repository**

Anthropic's GitHub repository anthropics/financial-services contains an agent plugin called earnings-reviewer, and one of its skills is earnings-analysis. That skill carries a reference file, `report-structure.md`, which supplies page-by-page templates and formatting requirements for an earnings update report delivered as a DOCX document. The values in its tables, such as `X,XXX` or `XX.X%`, are placeholders to be filled for a real company and quarter.

The first five pages divide into three blocks:

- Page 1 is the Earnings Summary.
- Pages 2-3 are the Detailed Results Analysis.
- Pages 4-5 are Key Metrics & Guidance.

Charts are assigned to the second and third blocks, with 2-3 embedded in each. For pages 2-3 the template lists quarterly revenue progression (Chart 1), quarterly EPS progression (Chart 2) and margin trends (Chart 3). For pages 4-5 it lists key metrics trends (Chart 4), a comparison of guidance against Street estimates, meaning analysts' expectations (Chart 5), and revenue by segment or geography (Chart 6).

The third block opens with a one-page Business Metrics section whose contents depend on the company under review. It reports whatever metrics that company emphasizes, with customer count, ARPU (average revenue per user), units and store count given as examples, and it covers comparison to expectations, trends and outlook. The accompanying Key Operating Metrics table sets each metric across four quarters, then adds the year-over-year change, the firm's own estimate and the variance from it.

The repository's README states that its agents draft analyst work product for review by a qualified professional and do not make investment recommendations.